A staff trainer at a charity notices that colleagues ask AI only for finished documents, and she wants an example of someone who came to see the job differently. Regan Marshall, IT Manager at YMCA South Australia, gives one in Anthropic's case study on how that organization uses Claude.

The setting was Children's Services, where a custom Claude skill responds to a draft risk assessment with coaching questions and leaves the work to the site director. "The reframing of the task from writing a risk assessment with AI to writing feedback on a risk assessment was a significant moment for me," Marshall said. Marshall then described the effect: "It shifted my perspective on making AI work more human-focused rather than result-focused." In practice the change was in the output requested, which became feedback on a person's draft in place of the document itself.